**Decision Guide: Matching a Symptom to Its Likely Cause in a Zoom Meeting SDK Unreal Build**

The Meeting SDK Unreal 5-Minute Preflight Runbook is a checklist to run before deep debugging of a Zoom Meeting SDK integration in Unreal. It ships as `skills/meeting-sdk/unreal/RUNBOOK.md` in the partner-built Zoom plugin of Anthropic's knowledge-work-plugins repository, where it is recommended practice and is not mandatory, since `SKILL.md` is the skill's entrypoint. Its "Fast Decision Tree" sorts failures into three branches.

**Do you see a 401 or a signature error?** Look at how the signature was produced. The runbook names three suspects: the claims in the backend signature, time skew, and a mismatch in the app credentials.

**Does the UI load while the join fails?** Turn to the data that was sent with the join. The runbook points to a wrong role, ZAK or password field, or to invalid meeting data. A ZAK is the credential it lists for host start flows when one is needed.

**Do events behave randomly?** Examine the listeners, which are the handlers registered to receive events. According to the runbook, they have either been attached multiple times or been detached too early.

| Symptom | Where the runbook sends you |
|---|---|
| 401/signature errors | Backend signature claims, time skew, app credentials mismatch |
| UI loads but cannot join | Wrong role/ZAK/password field, invalid meeting data |
| Random event behavior | Listeners attached multiple times or detached too early |

Each branch leads to a different part of the integration. The first concerns the backend signature and the app's credentials, the second concerns the values supplied for a particular meeting, and the third concerns when listeners are added and removed.